**Why the assistant missed a spring release**

A developer's coding-tips newsletter tool asks Claude Sonnet 5 to summarize what is new in a web framework. The drafts omit a version that shipped in April 2026, two months before the model's own release on June 30, 2026, and the developer suspects a bug.

The release date is the wrong date to look at. Claude Sonnet 5 (`claude-sonnet-5`) has a reliable knowledge cutoff of January 2026, and its training data cutoff is also January 2026. The reliable knowledge cutoff is the date through which a model's knowledge is most extensive and reliable. An April 2026 release falls after both cutoffs.

The developer can put the framework's release notes into the request, where the 1M-token context window leaves ample room. Another option is Claude Sonnet 5.6, the current Sonnet model, whose reliable knowledge cutoff is October 2026.